The scanner at a museum archive has just finished reading a box of letters. Minutes earlier, the cataloguing assistant's `transcribe_box` call (`toolu_01`) was answered with `status: "running"`, and Claude then called `wait` (`toolu_02`), the tool it uses when it has nothing else to do until a result arrives. The developer now has the transcription and wonders which call to attach it to.

With async tools on the Claude Messages API, both calls get an answer in the next request. One `tool_result` replies to the `wait` call. The other is a second result for the original call, and that one holds the outcome:

```json
{ "role": "user", "content": [
  { "type": "tool_result", "tool_use_id": "toolu_02", "content": "A result arrived." },
  { "type": "tool_result", "tool_use_id": "toolu_01", "content": "48 letters transcribed, 2 unreadable." }
] }
```

Because the second block has no `status: "running"`, it ends the `transcribe_box` call.